A benefits coordinator tried an AI chat tool once and found that it answered every employee with the same boilerplate, whatever plan the company actually had. She wants to know whether that is inevitable. Anthropic's case study on Newfront, an insurance platform, describes a test in which it was not. Newfront tested models on twenty difficult customer questions for its benefits chatbot. According to the case study, other AI models gave generic responses, while Claude incorporated specific details from individual client plans and delivered nuanced, accurate answers. Claude also understood complex insurance terminology and gave employees clear, accessible explanations of it. These observations come from Newfront's test, and the case study does not specify which Claude model version was used.